Is a `/v1/messages` request HIPAA eligible when it uses the `code_execution` tool so that Claude can call your tools from code? It is not. That combination of endpoint and tool is how Claude loops over tools, chains calls, and filters results in a container before they enter the context window. Claude Platform calls the feature programmatic tool calling and marks it as not eligible for HIPAA.